**`citations_delta`: one citation per event**

`citations_delta` is a delta type carried inside `content_block_delta` events when a Claude API response with citations is streamed. Every such delta holds exactly one citation. The client's job is to append that citation to the `citations` list of the `text` content block currently being streamed. A block supported by two passages therefore gets its list from two separate deltas.